**Org-level rate limits, Anthropic TypeScript SDK: which call reads them, and is there a setter next to it?**

Read them with `client.organization.rateLimits.list`, which accepts a params object.

```ts
const limits = await client.organization.rateLimits.list({ ...params });
```

Under the hood this is GET /v1/organizations/rate_limits, and the result has the type `OrganizationRateLimitsPageCursor`. There is no setter beside it, because `list` is the only method that `client.organization.rateLimits` offers; you won't find `update`, `create` or `retrieve` on that resource. Take care not to mix it up with `client.organization.workspaces.rateLimits`, a separate resource for a workspace's rate limits, which does have an `update` method alongside its `list`.